**Making the verifier match the challenge in a Zoom callback**

For a Zoom token exchange under PKCE (Proof Key for Code Exchange), the secret `code_verifier` has to correspond to the `code_challenge` sent during authorization. A freshly generated verifier cannot do that, so the OAuth callback needs the original, loaded from wherever it was saved, such as the session. The Zoom plugin's guide in Anthropic's knowledge-work-plugins repository flags the error that breaks this match: a second call, inside the callback, to the pair-generating helper `generatePKCE()`. The correct line is:

```javascript
const code_verifier = req.session.pkce_verifier; // Original verifier
```